A graduate student has finished a small improvement to a library she uses in her research tooling. Before she submits it, her advisor asks a simple question: under what terms will other people be able to use the code she gives away?

The library is the Anthropic SDK for TypeScript, and the CONTRIBUTING.md of its repository, anthropics/anthropic-sdk-typescript, states the terms: "By contributing to this repository, you agree that your contributions are licensed under the Apache License, Version 2.0." The agreement comes from the act of contributing, so submitting her improvement means accepting that license for it. The statement points to the repository's `LICENSE` file. She tells her advisor that her contribution will be licensed under the Apache License, Version 2.0, and sends him to `LICENSE` to read the terms.